# Code review: tool restrictions in a Claude Code subagent definition

The author wants a Claude Code subagent that can run shell commands and use the `github` MCP server, but never pushes and never changes files. The submitted frontmatter:

```yaml
---
name: repo-checker
description: Checks repository state and reports findings
tools: Read, Grep, Glob, Bash, mcp__github__*
disallowedTools: Bash(git push *)
---
```

**Comment 1: the `disallowedTools` line removes all of Bash.** An entry with a specifier, such as `Bash(git push *)`, doesn't block a single command in this field. The subagent loses the whole tool. Listing Bash under `tools` doesn't rescue it, because a tool named in both `tools` and `disallowedTools` is removed. Delete the line and add `Bash(git push *)` to `permissions.deny` in settings. That deny rule covers the main conversation as well as subagents, and it matches the command text that Claude writes.

**Comment 2: the no-changes goal isn't met once Bash is back.** A subagent with `Read, Grep, Glob, Bash` can still modify files through Bash. Switching to `disallowedTools: Write, Edit` has the same gap, since it drops Write and Edit and keeps Bash, MCP tools and the other available tools.

**Comment 3: the MCP entry is correct.** In `tools`, `mcp__github__*` grants every tool from the `github` server. For the reverse, `disallowedTools` accepts `mcp__github` or `mcp__github__*` to withhold that server's tools, and `mcp__*` to withhold the MCP tools of all servers.